The dpa-review skill of the privacy-legal plugin, published in Anthropic's claude-for-legal repository, does not stop its federal overlay check at GLBA, HIPAA, FERPA and COPPA. It also asks whether processing under a Data Processing Agreement touches another sectoral federal regime. Its list names VPPA for video-viewing records, CPNI for carrier data, DPPA for DMV records, TCPA / Shaken-Stir for call/SMS, GLBA Reg S-P for broker-dealers, and §5 of the FTC Act for unfair or deceptive practices around sensitive data.